**Q: Our organization added external storage, but it's still pending. Which Claude API call finishes the job so we can use it?**

You want Activate External Storage, a beta method of the Claude API. External Storage is a bucket in your organization's own cloud account, and this method verifies storage that is pending and makes it available. Send a POST that names the storage in the path:

```
POST /v1/organizations/external_storage/{external_storage_id}/activate
```

Because the method is in beta, the example requests include the header `anthropic-beta: efs-2026-10-01`. A successful call returns a `BetaExternalStorage` object describing the storage. Verification only runs on pending storage. Storage that is already available, active or draining comes back unchanged, and no check takes place.